A grant for workload authorization, as used by self-hosted Claude Managed Agents, names the agent and does not name a user. It carries the agent's ID, a tenant ID and a workspace ID. In the documented grant setup, the tenant and workspace IDs are always `default`. If a `wag` vault credential has a scope or an authorization server tenant (`aud_tenant`) set on it, the grant carries those values too.